Scheduled tasks and their runs aren't covered by custom data retention in the new unified Claude experience (Chat and Cowork unified) on Enterprise plans. That includes tasks created from a conversation, which keep running after the conversation is deleted. An admin stops them from running by turning off the Scheduled tasks setting in Organization settings.